**Q: My project looks strong on one of the two impact axes and mediocre on the other. Under the Optimization Function Selection skill in Anthropic's bio-research plugin, don't I need to do well on both?**

You don't. The skill evaluates a project on a two-axis framework suited to its type, and one of its key principles is "Either Axis Suffices": scoring well on one axis is enough. Its worked examples show this. BLAST scores VERY HIGH on being widely used but only LOW-MEDIUM on being critical, while cryo-EM tomography scores LOW on wide use and VERY HIGH on criticality, and both are judged impactful. The situation that the skill treats as a warning sign is a LOW score on both axes.